**Is there a built-in workflow for making my Claude app score better on my eval?**

*I've got an eval for my Claude-powered app and I keep tweaking things at random. Does anything walk you through improving against it?*

Yes. Run this command:

```
/claude-api hillclimb
```

It starts a guided workflow for hill-climbing on an eval. Hill-climbing here means improving a Claude-powered app in repeated rounds against a fixed eval, so that every round is measured by the same yardstick. The workflow runs the eval, reads the failures, changes something in your codebase and measures again. Before the rounds begin it asks you questions about the plan, each with a recommended default you can simply accept, and it needs your approval of that plan to start.